**Release date and retirement floor for Claude Sonnet 5.6**

*A teammate put "Sonnet 5.6 shuts off December 21, 2027" on our roadmap. Is that a fixed end date?*

That date is a lower bound, not a scheduled shutdown. Anthropic lists retirement for Claude Sonnet 5.6 as "not sooner than December 21, 2027", so the model stays available at least until then, and no exact end date is given. A more accurate roadmap entry would read "earliest possible retirement: December 21, 2027".

The model was released on December 21, 2026, exactly one year before that floor. Its status is Active (latest), and Anthropic describes it as "the best combination of speed and intelligence".